**Our designer wants the logo and colors for the thing customers click to hook up their Claude billing. Where do those come from?**

Anthropic publishes them. For Linked billing, the beta Claude Platform OAuth feature in which a customer's Claude organization pays for the usage your app bills to it, that control is the "Link your Claude organization" button. The page at https://platform.claude.com/docs/en/manage-claude/oauth-apps/buttons#linked-billing supplies its HTML, CSS, colors, and logo, so your designer and front-end engineers can work from the same reference.

The customer's approval itself takes place on Anthropic's page at `auth.claude.com`, outside your product. Claude Platform OAuth is a prerelease Beta Service: endpoints, parameters, and behavior can change during the beta, and it might not be suitable for production use.